Three places could plausibly hold an app's credentials in a request to `auth.claude.com`, and the Claude Platform OAuth beta accepts one. A URL query string gets the credentials rejected. An HTTP Basic `Authorization` header is not read for credentials and may cause a refusal at the pushed authorization request (PAR) endpoint, so omit it. That leaves the request body, which the PAR, token, and revocation endpoints accept as JSON or as `application/x-www-form-urlencoded`, provided the format is declared in a matching `Content-Type` header.